**How to follow an Outcomes grade-and-revise loop in Python**

Outcomes, part of the Claude Managed Agents beta, pairs a writer agent with a grader: a second agent, in its own context window, that checks the writer's artifact against a rubric. To watch the loop, stream the session's events with the Anthropic Python SDK. These steps assume that `session` already exists and has received a `user.define_outcome` event.

1. Open the stream with `client.beta.sessions.events.stream`, passing the session ID and the beta identifier `managed-agents-2026-04-01`.
2. Iterate over the stream and branch on `ev.type`.
3. Treat `span.outcome_evaluation_start` as the handoff. The writer has finished a draft or revision, and the grader is beginning its evaluation.
4. Treat `span.outcome_evaluation_end` as the close of one grading pass. Read the verdict from `ev.result` and the feedback text from `ev.explanation`.
5. Leave the loop when the verdict belongs to the set of terminal results.

```python
import anthropic

client = anthropic.Anthropic()
BETAS = ["managed-agents-2026-04-01"]
TERMINAL = {"satisfied", "max_iterations_reached", "failed", "interrupted"}

res, iters = None, 0
with client.beta.sessions.events.stream(session.id, betas=BETAS) as stream:
    for ev in stream:
        if ev.type == "span.outcome_evaluation_start":
            print("writer: " + ("draft" if iters == 0 else f"revision {iters}"))
        elif ev.type == "span.outcome_evaluation_end":
            res = ev.result
            print(f"grader pass {iters}: {res}")
            print(ev.explanation)
            iters += 1
            if res in TERMINAL:
                break

print(f"done: {res}")
```

The counter `iters` advances only when a grading pass ends, so the first start event is labeled as the draft and each later one as a numbered revision. Because `res` is assigned on every end event, it holds the final verdict after the `break`.